**What options can I put in the URL when listing compliance groups?**

*I'm new to the Claude API and got a basic call to `/v1/compliance/groups` working. Are there ways to narrow it down or control what comes back, and do I have to set any of them?*

List Compliance Groups (`GET /v1/compliance/groups`) accepts three query parameters, and all of them are optional:

- `limit` caps the number of results.
- `name_prefix` filters groups by the start of their name.
- `page` carries a pagination token from an earlier response's `next_page` field.

A bare request with no query string is valid. Here is one that uses two of the parameters:

```bash
curl "https://api.anthropic.com/v1/compliance/groups?limit=100&name_prefix=Engineering" \
    -H 'anthropic-version: 2026-10-21' \
    -H "Authorization: Bearer $ANTHROPIC_COMPLIANCE_API_KEY"
```